Generating a report on your Claude Code working patterns has a token cost, which lands on your plan or API usage, because the analysis travels through whichever provider and account handle your ordinary sessions. No particular plan or provider is required to get the report. Every plan and every provider can run the command behind it, `/insights`.